A hobbyist who mostly writes Python has finished a small patch to a Go library. His indentation and spacing are uneven, and he does not know which style the project expects or how to apply it.

The project is the Anthropic SDK for Go, the library for reaching the Claude API from Go applications, kept in the anthropics/anthropic-sdk-go repository. Its CONTRIBUTING.md says that the library uses the standard gofmt code formatter. The repository provides a script for formatting, so he runs one command from his clone:

```sh
$ ./scripts/format
```

Running `./scripts/format` is the way the contributing guide gives for formatting code in this SDK, and gofmt is the formatter that decides how his patch is laid out.